**Q: Every month our close slips because someone is waiting on someone else and nobody notices until late. Does the Finance plugin for Claude have anything for organizing the close itself, rather than the accounting entries?**

Look at the `close-management` skill. In the Finance plugin for Claude, it manages the month-end close process with task sequencing, dependencies and status tracking. It is meant to be used when planning the close calendar, tracking close progress or identifying blockers. For the problem you describe, the dependencies and blocker identification are the relevant parts, since they deal with which tasks wait on others and what is holding up the close.